**Revocation under the deprecated `org:billing_attribution` scope**

`org:billing_attribution`, the deprecated predecessor of `billing:attribution` in Claude Platform OAuth (beta), changes how revocation works. Sending an access token from such a connection as `token` to `https://auth.claude.com/v1/oauth/revoke` ends that token only, and the connection remains. To end the connection, send `connection_id` or `user_profile_id`. Even after the connection ends, one of its access tokens might keep working until it expires.